**When a Claude-made widget can reach other services**

A home screen widget built by Claude doesn't start using a connector (a connected app), an outside website, or Claude itself until permission is given. Once granted, that access continues with the Claude app closed. The limit is a single connected app per widget, so content from several apps has to be combined by a scheduled task. In Claude for Android, where custom widgets are a beta for Pro, Max, and Ultra plans, the permission is given by tapping "Allow" in the app.